**Letting Claude Code work on files in neighboring folders**

Suppose a task touches code in `../apps` and `../lib` as well as the folder where you launch Claude Code. Reading and editing in those extra locations becomes possible once you name them at startup with `--add-dir`, as in `claude --add-dir ../apps ../lib`. Every path is checked first and must be an existing directory. Two limits apply. A network location like `\\server\share` is, in most cases, not accepted. Also, most `.claude/` configuration inside those folders goes undiscovered, because `--add-dir` provides access to files only.